**A 404 when nobody has asked for a connector**

A `404` while looking up member requests for a directory connector can simply mean that none of the organization's current members has asked for it. Suppose a script sends the correct beta header, `anthropic-beta: ce-connectors-2026-09-16`, and names a connector that no current member requested. The Claude API replies with `404`. That is the defined behavior of `GET /v1/organizations/connector_requests/{directory_connector_id}`, the Get Connector Request endpoint of the Connectors API, which is in beta and open only to Claude Enterprise organizations.